Clearing tool results on the Claude API invalidates cached prompt prefixes and incurs cache write costs, so a pass that removes only a few tokens may not be worthwhile. Context editing (beta, header `context-management-2025-06-27`) lets a developer set a floor: the strategy is skipped whenever the API can't clear the specified number of tokens. No floor exists unless one is configured. The setting is `clear_at_least` on tool result clearing (`clear_tool_uses_20250919`), shown here in Python alongside a trigger:

```python
{
    "type": "clear_tool_uses_20250919",
    "trigger": {"type": "input_tokens", "value": 30000},
    "clear_at_least": {"type": "input_tokens", "value": 5000},
}
```